Sometimes a file has already been read by the time it becomes clear that the connected Drive or other document store does not match the business owner. For that case, Anthropic's Small Business plugin instructs Claude to disclose the read, remove the content from its working set and keep all of it out of any deliverable. Summarising the content is not allowed; it is thrown out. The instruction is the fourth and last rule in the plugin's `tenant-scope.md` file.